Disk space is running low on a sandbox host, and the systems administrator plans to trim the big log file that her agent setup keeps writing. The setup is the openshell-policy reference from Anthropic's claude-quickstarts repository, and the file is its ledger, the record of every proof, decision, stop and change of policy.

Trimming it would change behavior. The reference reads its control state from the ledger: stops, breaker counts, and the record of which sandboxes agentpolicy made. Losing part of the ledger therefore lifts stops and replaces sandboxes.

ARCHITECTURE.md names this as an open point, "Control state in the audit log". It says this state belongs in a small store of its own that refuses when it goes missing. Such a store would also let the ledger be rotated, which is what she was hoping to do.